`claudeAiImport.exportEnabled` changed for third-party (3P) Claude Desktop deployments in v18.19841.1 (2026-12-01): an export now also holds designs and slide decks (beta). Import brings them over if the new computer allows them and the user chooses "Import as my own". They arrive without comments or script-saved data. Removing that import deletes the designs and slide decks, along with any changes made to them since.